**I'm new to Claude Managed Agents and run tools on my own servers. Does my agent need a special tool to get at its memory stores? And what happens with a store I attached as read-only?**

The regular file tools are enough. In a self-hosted environment, the SDK worker class `EnvironmentWorker` (Python, TypeScript or Go) downloads each attached memory store into a directory and adds that directory to `allowed_roots`, the file tools' list of permitted directories. The agent then works on memories with `read`, `write`, `edit`, `glob` and `grep`. Any store attached at session creation with `access: "read_only"` is also added to `read_only_roots`. The worker handles both lists when it claims the session's work item.